Creating a campaign, setting up an automation, building a segment and looking through Omnisend data are all tasks that can be done directly from Claude. The Claude marketplace listing that offers them is Omnisend MCP, whose description says users can "Create campaigns and automations, build segments, and explore your Omnisend data directly from Claude."